**Design note: how Chrome permissions map to what Claude in Chrome does**

Claude in Chrome is an extension for Google Chrome through which Claude reads, clicks, and navigates websites with the user. Tasks come from the side panel, Claude Cowork, or Claude Code. The permissions below are among those that a user must grant to install and use the extension, grouped here by purpose.

**Seeing and acting on a page.** `scripting` lets Claude read webpage text. `debugger` is the permission that gives Claude actual control of the browser: clicking buttons, typing text, and taking screenshots when asked to complete a task. `system.display` reports the screen size so that automated clicks land in the right places.

**Handling tabs.** With `tabs`, Claude opens, closes, and switches between tabs. With `tabGroups`, it gathers the tabs that it opens into their own group in a different color, which separates Claude's work from the user's personal browsing at a glance.

**Timing and attention.** `alarms` allows scheduled tasks to run at times the user chooses, such as a daily check of a website. `notifications` sends an alert when a task finishes or the user has to act, and `offscreen` plays notification sounds in the background.

**Files.** `downloads` lets Claude download files from websites and open them when the user asks it to save or work with files in an automated workflow.

**Risk.** `webNavigation` lets Claude intervene if it detects that the user is on a high-risk website. The extension is also enhanced with Anthropic's safety classifiers. It remains risky all the same, because Claude interacts directly with websites on the user's behalf.